**Which effort levels does a Claude model support?**

Five effort levels appear in the Claude Models API: `low`, `medium`, `high`, `xhigh` and `max`. A model's support for each is reported through a `CapabilitySupport` object, which carries one boolean named `supported`. Four of the levels are typed simply as that object, while `xhigh` is the one level whose value may be null. The five level fields and an additional `supported` boolean belong to `EffortCapability`, the object that describes effort (reasoning_effort) capability.

```
low, medium, high, max: CapabilitySupport
xhigh: CapabilitySupport or null
```